**Question.** `accumulated_message` sounds like a snapshot of whatever has arrived so far. Can I poll it mid-stream for a progress meter? This is the Claude API through the Anthropic Ruby SDK.

**Answer.** It isn't a partial snapshot. `stream.accumulated_message`, called on a stream from `client.messages.stream`, waits until the stream has ended and only then returns the message. That message's `usage` holds the final usage and its `content` holds the content blocks:

```ruby
message = stream.accumulated_message  # waits for the end of the stream
puts message.usage.output_tokens      # final usage

message.content.each { |block| puts block.type }
```

For visible progress, loop over `stream.text.each { |text| print(text) }` instead, and do it before this call, since `stream.text` yields nothing after the stream is consumed.